A freelance web developer has downloaded Anthropic's collection of skills for Claude and wants to know whose outside software might be bundled in, and on what terms. The answer is in `THIRD_PARTY_NOTICES.md`, a file in the GitHub repository anthropics/skills. Skills are folders of instructions, scripts and resources that Claude loads dynamically for specialized tasks.

The file opens by saying it sets forth "attribution notices for third party software that may be contained in portions of this product." Its entries are grouped by license. Under each license heading come the components, with version numbers and copyright holders, and then the full license text. The BSD 2-Clause License group lists imageio 2.37.0 and imageio-ffmpeg 0.6.0, and the GNU General Public License v3.0 group lists FFmpeg 7.0.2. To check a component, she finds its name, notes the heading above it, and reads the text below.